**We deployed standard Claude Opus 5.5 in Microsoft Foundry, hosted on Azure. Will passing a speed field make that deployment fast?**

That isn't how Foundry does it. On Microsoft Foundry, the deployment sets the speed, and fast mode has its own model IDs, which end in `-fast`. To use it, send your Messages API requests to a deployment of the fast mode model and leave `speed` out of the request.

Your model choice does fit. On Microsoft Foundry (hosted on Azure), fast mode is available through the Messages API for Claude Opus 5.5, and no other model is listed for that hosting option. Fast mode runs the same model with a faster inference configuration, giving up to 2.5x higher output tokens per second at premium pricing.